**Marked images with undeterminable dimensions**

A marked image, meaning an image block with `"transformations": {"oversized_image": "error"}` in a Claude Messages request, is rejected if the API cannot determine its dimensions. It is not passed through to the model. The error in this case reports that the image's source dimensions could not be determined, which differs from the message about exceeding the maximum size. No image that sets `"error"` reaches the model resized.